A museum kiosk answers visitor questions with Claude. Its code wraps each call in a bare `except Exception`, so the developer's own typos show the same "try again later" screen as a dropped network or a rejected request.

The Anthropic Python SDK offers a narrower class to catch. It raises a subclass of `anthropic.APIError` in two situations: when it can't connect to the API, and when the API returns an error response with a 4xx or 5xx status. Catching the base class covers both:

```python
import anthropic

client = anthropic.Anthropic()
try:
    message = client.messages.create(
        max_tokens=1024,
        messages=[{"role": "user", "content": "What is a fresco?"}],
        model="claude-opus-5-6",
    )
except anthropic.APIError:
    print("Please try again later.")
```

For more detail, the kiosk can separate `APIConnectionError`, raised when the API is unreachable or the request times out, from `APIStatusError`, raised on an error response.